**Asking an MCP server for the data at a URI**

An application that wants the names of the documents on an example Model Context Protocol (MCP) server can have its MCP client ask for the resource at the URI `docs://documents`, and the list of names comes back in the reply. Reading any resource follows this exchange of two messages. The client's outgoing message, which names the URI, is a ReadResourceRequest, and the server's reply is a ReadResourceResult.